**Q: Our agents already execute in self-hosted sandboxes. Is "self-hosted Claude Managed Agents" just a rename of that setup?**

No, it is a broader offering. Anthropic launched self-hosted Claude Managed Agents on November 12, 2026, and it went beyond self-hosted sandboxes. With it, the customer operates the entire Managed Agents service on its own infrastructure, so the sandboxes are no longer the only part that you run. Agents, sessions, and session history are stored on that infrastructure as well.

To move from self-hosted sandboxes to the full self-hosted service, contact your Anthropic account team. That was the route the launch gave for requesting access.